**Q: I've used plenty of Claude plugins, and I want to know how search works in the Product Hunt one. Is there just a single search tool?**

No. The Product Hunt plugin for Claude has several tools whose names point to search and discovery: `find_alternatives`, `find_investable_startups`, `search_launches` and `semantic_product_search`. They are four of the 18 tools on the plugin's Claude marketplace listing. The listing names them without documenting their inputs, but it does describe the research the plugin is meant for: discovering software across more than a decade of Product Hunt launches, comparing tools through community ratings and reviews, and shortlisting recent startups for investment research.